**I'm building my first Zoom App and I'm a bit lost. Where do I get the client ID and secret? And I assume it's fine to put both in my frontend code, since the app needs them for OAuth?**

Both values come from the same place, but the secret does not belong in the frontend. The Zoom Apps SDK reference in the partner-built Zoom plugin, in Anthropic's knowledge-work-plugins repository, says to open Zoom Marketplace, select your Zoom App and go to App Credentials. That page supplies `ZOOM_APP_CLIENT_ID`, used for OAuth and app identity, and `ZOOM_APP_CLIENT_SECRET`, used for the OAuth token exchange. Both are required `.env` keys. The reference's note on the secret is explicit: "Keep `ZOOM_APP_CLIENT_SECRET` server-side only."